A freelance Java consultant has cloned a web-based tool server sample for a client demo and cannot tell which setting chooses how it is served. For a Spring AI Model Context Protocol (MCP) server built with the WebFlux starter, such as the `starter-webflux-server` example in the spring-projects/spring-ai-examples repository, serving over Streamable HTTP takes one property:

```properties
spring.ai.mcp.server.protocol=STREAMABLE
```

The value is written in capitals. This property should not be confused with `-Dspring.ai.mcp.server.stdio=true`, the argument passed to `java` when launching the STDIO version of the weather server. The HTTP-based server also has looser logging rules: writing to standard output is fine there because it does not interfere with HTTP responses, whereas in a STDIO server it corrupts the JSON-RPC messages.